When a project is deleted in the new unified Claude experience on an Enterprise plan, whether by hand or through the project data retention period, its project memory goes with it. Memory at the account level instead follows the period set for chats. One group falls outside these rules: the memory of people who have left the organization isn't covered by custom data retention.